Two Verification Portal answers given on the way to Enterprise Frontier Safeguards, a Claude Platform beta, can't be reversed without contacting Anthropic support. One is the recorded confirmation that an organization processes no protected health information (PHI). The other declares that people outside your business use your product or service; selecting it cuts off access meant only for internal use, and some requests may be blocked. That second answer, which has no self-service path back to **Internal use**, is labeled **Customer use**.